PR Steward, Claude's feature for fixing pull requests, starts by itself on a listed bot's pull request once a check fails or times out on the latest commit. That has to happen within 24 hours after the pull request is opened, reopened, marked ready for review, or pushed to. A listed bot is one named in the repository's `.claude/skills/steward/SKILL.md`, and the **Steward** option must be **On** or **On (including drafts)**. Exceptions exist, such as pull requests from `github-actions[bot]`.